Twinkle Hub is an independent service and not an official government one, although the data that it makes queryable is government and parliamentary open data. Its listing in the Claude marketplace sets a limit on how results should be relied on: "For anything with legal effect, the originating agency's published document governs."